An omitted `injection_location` object enables both locations. When an `environment_variable` vault credential is created in Claude Managed Agents (beta) without this object, which selects the request parts that receive the secret, the placeholder is replaced in headers and in the body alike. Omission is the way to ask for that default, and `null` does not stand in for it. An explicit `null` for the whole object, for `header` or for `body` is answered with a 400 error carrying the message "omit the field instead".